**Prior Therapy and Active Infections exclusions (clinical-trial-protocol skill)**

Prior Therapy and Active Infections are the first two exclusion categories in the clinical-trial-protocol skill from Anthropic's anthropics/healthcare repository. Prior Therapy covers an earlier same or similar intervention; recent chemotherapy, targeted or investigational therapy, with the washout period specified; recent radiation to the target; recent major surgery; and recent immunotherapy or biologics. Active Infections covers HIV, with controlled HIV optionally treated as acceptable; active hepatitis B or C, with testing and controlled status specified; and active systemic infection that requires IV antibiotics.